Claude Tag is not limited to answering one request at a time. As a member of a team's Slack workspace, Claude can also run routines on a schedule. It can further hold a standing responsibility, meaning an ongoing duty that it acts on when something happens in the Slack channel.